**Who can add people to a Claude Console organization?**

Someone who wants a colleague added to a Claude Console organization, or wants an outstanding invitation withdrawn, needs a particular role to do it. Member and invitation management is restricted to organization Admins. A developer on the team who lacks that role has to ask an Admin to send or revoke the invitation, and this is why the invitation procedure begins with logging in as an Admin.